**Showing staff when the next run is due**

Rosa, a school IT coordinator, wants her portal to show when the attendance summary agent runs next. She wrote her own cron parser, and her monitor raises an alarm if a run hasn't started on the exact second.

For a Claude Managed Agents deployment (beta), the deployment object already computes this. `schedule.upcoming_runs_at` lists up to 5 timestamps of upcoming cron occurrences:

```json
"upcoming_runs_at": [
  "2026-03-17T16:00:00Z",
  "2026-03-18T16:00:00Z"
]
```

The list is non-empty for both active and paused deployments. For a paused one it shows what the schedule would do if unpaused, so Rosa should check `status` before promising a run. It is empty once the deployment is archived (`archived_at` set). Each fire is offset by a small per-schedule jitter, so a run starts at or shortly after its listed time, and her alarm needs some tolerance.